Luis drafted his Model Context Protocol (MCP) group's purpose and scope in a personal wiki page, using headings he made up. A reviewer asks where the official version lives.

SEP-2149, the MCP Group Governance and Charter Template (Final, created 2025-01-15; a record of the accepted design without later changes), requires every Working Group and Interest Group to maintain a charter that follows its template structure. The charter is an MDX file in the modelcontextprotocol repository at `docs/community/<group-name>/charter.mdx`, and it is also added to `docs/docs.json`. A copyable version of the template is published at `docs/community/charter-template.mdx`. Luis should copy that template into his group's charter path, move his wiki text under the template's headings, and add the new file to `docs/docs.json`.